`GetUnassignedUserList()`, a method of the Data role's `IBOData` interface in the Zoom Windows Meeting SDK, returns the IDs of users who have not been assigned to a breakout room. Another `IBOData` method, `IsBOUserMyself(userId)`, reports whether a given ID is the current user's. The breakout rooms example in the Zoom plugin for Claude concludes that nobody is unassigned when the list is null or when its `GetCount()` is 0.

```cpp
IList<const zchar_t*>* unassigned = data->GetUnassignedUserList();
if (!unassigned || unassigned->GetCount() == 0) {
    std::cout << "[BO] No unassigned users" << std::endl;
    return;
}
```